The `termination-review` skill in Anthropic's employment-legal plugin (claude-for-legal repository) handles non-lawyer users with one question: "Have you reviewed this termination with an attorney?" It tells Claude to ask this when the configured Role is Non-lawyer. A yes lets the review proceed, while a no leads Claude to supply a brief the user can bring to an attorney. Past this gate, Claude must not produce a "Clear to proceed" output without an explicit yes. A document marked DRAFT and flagged for attorney review is still permitted.